Claude Science, the beta feature that adds scientific research tools to Claude, keeps more than the output of a piece of work. Whenever a result is saved, a record of how that result was made is saved with it. A researcher using Claude Science, which offers tools such as running analysis code and searching scientific databases, therefore has each result and an account of its origin together.